**Worked example: call prep with the Common Room plugin**

Suppose a rep using the Common Room plugin, from the partner-built folder of Anthropic's knowledge-work-plugins GitHub repository, asks Claude to research an account and prepare for a call. The plugin's my-company-context.md reference holds that some skills give better output when they know what the user's company sells, its ideal customer profile (ICP) and its competitive positioning. That knowledge allows research, call prep and outreach to fit the rep's particular product and value proposition.

Following the reference, the first move is to fetch Common Room's `Me` object, which supplies the rep's company name and title. A Common Room lookup of that company comes next, then a web search if the data is sparse or looks stale.

Now consider two versions of the conversation. In the first, the rep has already explained what the product does and who buys it. The reference tells Claude to check the current conversation for a description of the product, ICP or value proposition, so the context is available and no question is needed.

In the second version, the rep has said nothing of the kind, and the `Me` object, the lookup and the web search have not produced company context either. Only then does the reference call for a question, once per session: "To tailor my recommendations, can you briefly describe what your company does and who your ideal customers are?"

With the context gathered, the account research presents its findings against the rep's ICP, using reasoning such as "This account fits your ICP because..." The talking points for the call are built around the value of the rep's product rather than generic advice.